**Reported `list_cost` equals my cap exactly, yet the Managed Agents session kept going for another request. Bug?**

Rounding can explain that. Claude Managed Agents (beta) enforces a session budget against the exact, unrounded list cost, which is the session's consumption priced at public list rates. The `list_cost` values shown on the session and on its events are rounded to the nearest whole cent. A reported figure can therefore sit up to half a cent above or below the amount that enforcement uses. For example, an exact cost of 99.6 cents is reported as `"100"`, but a session capped at `"100"` is still under its budget at that point, so the platform can admit another model request.